Five questions come up when a Claude API application changes the effort level (the cost-versus-quality setting) by sending a system message with a beta header. Where must the message go? When does the change start? How long does it last? Which errors and restrictions apply? Do this platform and this model support it? The feature in question is per-message effort, and `https://platform.claude.com/docs/en/build-with-claude/effort-per-message.md` answers each of these questions and shows the request shape.